**Recovering the diff view in Claude Code for VS Code**

When code changes fail to display in Claude Code in VS Code, clicking one of the diffs makes another attempt at loading. Reloading the window is the alternative. A developer reviewing Claude's edits can apply these steps after seeing `Couldn’t load the diff view or code colors`, and equally after seeing the shorter message `Diffs didn’t load`.